Single-request timing and log sizing are two cheap routes for measuring a change in a measured latency search on a Claude API workload. Both show seconds only and leave quality untested. A change measured either way therefore still meets the eval once, either inside a combination (a set of changes switched on together) or in the later step that removes each kept change once. Changes sized from logs have one further restriction: they are not crossed into the combinations.